# Worked Example: Checking .NET Code with the Microsoft Docs Plugin

A developer is preparing a C# change that targets .NET 8 and works with Azure Blob Storage. The developer uses Claude with the Microsoft Docs plugin installed and wants to confirm the APIs involved before the code ships.

**First request.** The code calls a method that the developer wants to confirm, so the developer sends one of the prompts suggested in the plugin's marketplace listing:

> "Verify that the method HttpClient.GetStringAsync exists in .NET 8"

This is the kind of question that the plugin's `microsoft-code-reference` skill is meant for. That skill validates SDK (software development kit) code against two things: official API references and working examples. It confirms method signatures, parameter types and deprecation status, so the developer could also ask about the parameter types and whether the method is deprecated.

**Second request.** For the storage part of the change, the developer wants examples and uses another suggested prompt:

> "Show me code samples for the Azure Blob Storage SDK in C#"

The listing offers two further sample prompts for other situations: "How does Cosmos DB partitioning work?" and "Find the quickstart guide for Azure Functions in Python".

**Why the developer works this way.** An invented method name or parameter is an example of a hallucination, an answer with no basis in fact. The listing says that Microsoft Docs helps prevent hallucinations because responses are grounded in first-party Microsoft content, and it describes the technical information supplied as accurate and up to date.